**Chat and session tag reports: setup checklist**

A report with chat and session tags, a Usage and Cost Analytics API beta for eligible Claude Enterprise organizations, depends on four things:

- Access
- A tag key
- An Analytics API key
- A tag that members can add to chats and sessions

The first three are the prerequisites for a report by project tag. Tagged projects are optional.